**For an unlisted Claude API route I was going to use plain `net/http` and rewrite the retry logic myself. Is there a shorter path in Go?**

Stay on the client you already have. The types in the Anthropic Go SDK are built for the documented Claude API, but the library can still be used with undocumented endpoints, parameters and response properties. For endpoints, it exposes HTTP verb methods such as `client.Get` and `client.Post`. Requests made that way respect the `RequestOptions` configured on the client, retries included, so you don't need to rebuild that logic.

```go
var (
	params map[string]any
	result *http.Response
)
err := client.Post(context.Background(), "/unspecified", params, &result)
if err != nil {
	panic(err)
}
```

Replace the placeholder `/unspecified` with the route you are calling.